**Q: My vault exists but it's empty. What's the call to put a secret in it, and can my tests read the secret back to confirm it saved?**

In the Claude Managed Agents beta (header `managed-agents-2026-04-01`), the Python SDK method is `client.beta.vaults.credentials.create`. Pass the vault's ID, a label, and an `auth` object whose `type` picks the kind of credential:

```python
bearer_credential = client.beta.vaults.credentials.create(
    vault_id=vault.id,
    display_name="Linear API key",
    auth={
        "type": "static_bearer",
        "mcp_server_url": "https://mcp.linear.app/mcp",
        "token": "lin_api_your_linear_key",
    },
)
```

Reading the secret back won't work. `token`, `access_token`, `refresh_token`, `client_secret` and `secret_value` are write-only fields that no API response ever includes, so a test can't compare them against what it sent.